A site reliability engineer has done the careful work. Claude Desktop refused the host key for an SSH session, but terminal `ssh` raised no question about it. He reran his command with `-v -S none` added, entered no password, and compared every `Server host key:` fingerprint with the machine named in the following `Host '<name>' is known` line. His jump host, the machine between his computer and the server, had no such fingerprint line, so he checked it with `ssh -v -S none <jump host>`. Everything matched.

When every fingerprint matches its machine's own, the next step is to retry the connection in Claude Desktop. If Desktop refuses the key again, he should get Desktop's logs. This path applies only when all fingerprints match: with a mismatch or an unchecked fingerprint, he shouldn't connect again and should remove the saved key.